**A teammate told me the Claude Code VS Code extension can't ask for plugin settings and I have to use a terminal. Still true?**

That was the case before v2.1.285. In those versions, installing from the extension's Manage plugins dialog showed no options form, so you set `userConfig` values, the options a plugin declares, from a terminal session with `/plugin configure <plugin>@<marketplace>`.

From v2.1.285 on, a form appears once you've installed the plugin in the Manage plugins dialog. It asks for options that are still unset, marked `required`, and lacking a `default` value. It doesn't cover the remaining options, so to set those, open the plugin's options form.